# Worked example: approving a request without naming a period

A member of an organization that bills in USD was blocked by a weekly spend limit and asked for an increase. An admin approves it through the Claude API's beta Approve Spend Limit Increase Request endpoint, sending this body:

```json
{
  "amount": "50000"
}
```

**Which period gets the limit?** The optional `period` parameter accepts `"daily"`, `"weekly"` or `"monthly"` and falls back to the period the member was blocked on. The member was blocked weekly, so the new limit is a weekly one. To write a monthly limit, the admin would add `"period": "monthly"`.

**What changes?** The API writes a per-user spend limit at `amount`, here $500.00, for the requester and transitions the request to `approved`.

**What comes back?** The response is an object of type `spend_limit_increase_request`. It contains `id`, `actor` (the submitter), `created_at`, `period`, `resolution`, `resolved_at`, `resolved_by`, `spend_limit`, `spend_summary` and `status`. Of the three possible statuses, `"approved"`, `"denied"` and `"pending"`, this request now shows the first.

**Is the member free to spend up to $500.00 that week?** The response alone does not settle that. The `spend_summary` field, when it is not `null`, is one per-member row of the effective-limit report at `GET /spend_limits/effective`, and a row reports on a single `period`. Periods resolve independently, so a different period may still cap the member. For the same reason, a row whose `amount` is `null` says only that no limit applies for that row's period.